Slack Enterprise Grid workspaces appear in the Claude Tag API's lists only if they are set up. A Grid workspace that isn't set up is absent, so a loop over the listed workspaces skips it. The place to check for these workspaces is claude.ai, which makes that check part of an audit in an organization that connected a Grid. The Claude Tag API is a beta feature, available to Claude Enterprise organizations only.